**Q: My custom hillclimb adapter should stamp the report with where the data came from and when. Which fields, and what types?**

Fill in the optional top-level `source` object in `state.json`. The renderer shows it as a grey header bar in `report.html`.

```ts
source?: {
  path:         string,
  n_files:      number,
  content_sha:  string,
  generated_at: string,
}
```

`path` is the relative path of the data directory, and `n_files` is a number. `content_sha` is a sha256 computed over sorted (relpath, file-sha) pairs. `generated_at` is an ISO 8601 timestamp string. Because the object is optional in the v2 schema, omitting it is valid, and the renderer hides what is absent.